**How does Claude get at my other tools, and who decides what it can reach?**

*I'm brand new to Claude Cowork. A colleague says hers works straight from Figma and Miro. Does it hook into everything automatically?*

You choose what it hooks into. In Claude Cowork you add a connector for each tool you want Claude to use, so working with Figma and Miro means connecting each of them. Permissions and access stay under your control.

Your colleague's setup is worth copying, since Claude is more powerful when it works directly with your systems. In a competitive design audit, for example, the Figma connector lets Claude compare competitor screens with your own current frames.